**Q: Somebody deleted a couple of test files and edited another during our modernization. Will Claude put them back when I run the plugin's verify step?**

It won't. The `/code-modernization:modernize-verify` command, part of the Code Modernization plugin for Claude Code, treats removed or changed test files as a matter for a person's review, and it tells Claude that those changes are never its to undo. Someone on your team has to look at the deletions and edits. This matches the command's wider rules for Claude: it never hand-edits the tests, the built code, an output or a result to improve a verdict, and it never ticks or approves anything that a person owns.